**A log that shows authentication and still fails**

Imagine a log from a Claude Enterprise MCP tunnel on Docker Compose that contains both `relay authenticated` and `at capacity` after a change. It doesn't pass, because the first string is required and the second must be absent. The log to read is the output of `docker compose logs tunnel-client`. Every platform then has one more step, a tool call that tests the tunnel, skipped only if another procedure's steps led you to make the change.